An executive assistant lets an AI agent read her manager's inbox and look things up online. She types only ordinary requests, so she asks a colleague whether anything could make the agent misbehave without her noticing. It could, according to Anthropic's guide "Zero Trust for AI Agents," through indirect prompt injection, which the guide calls the more insidious threat compared with malicious text entered directly as user input. Attackers embed malicious instructions in external data sources that agents process, such as web pages or emails. The user never sees the malicious payload, and the agent executes it as if it were a legitimate request. For the underlying reason, the guide cites Microsoft Research as confirming that large language models cannot reliably distinguish between informational context and actionable instructions.